If fast mode for Claude Opus 5.6 is missing on your platform and your code runs on Claude Opus 5 or Claude Opus 5.5, two routes remain: use Claude Opus 5.5, or accept standard speed. For a Claude Opus 5.5 Messages API request, the second route takes two edits. Replace `"model": "claude-opus-5-5"` with the new ID, and drop `"speed": "fast"`. The result keeps the same `max_tokens` and `messages`:

```json
{
  "model": "claude-opus-5-6",
  "max_tokens": 4096,
  "messages": [{ "role": "user", "content": "..." }]
}
```